**I tried to continue a paused Claude response and got `resumption_token_check_unavailable`. I assume my token is dead and I have to start a new turn?**

Your token is fine. In the Claude Messages API (beta reference for `POST /v1/messages`), `resumption.token` is the token returned by a paused response, which you send to continue it. The error `resumption_token_check_unavailable`, returned with HTTP status 529 in `error.details.error_code`, means the server cannot check that token for a temporary reason. The token stays usable, so send the same request again.

Starting over is the remedy for a different error. With `resumption_token_unusable` (HTTP 400), the request could not continue from the token, and you start a new turn by removing the token and the blocks you appended, or on a Thread, by creating a new Thread.